Several scientists at a biotech startup have asked their operations lead to let the whole group search Synapse from inside Claude. The company is on Claude's Team plan, and the operations lead is its Organization Owner.

The Synapse.org connector by Sage Bionetworks does this, and on Team and Enterprise plans the Organization Owner adds it for the team:

1. Go to Organization settings > Connectors.
2. Click the Add button to browse all available connectors.
3. Find Synapse.org and add it for the team.

The connector gives Claude search plus data and metadata retrieval on Synapse. Each project's access controls still govern the data: some is public, and some needs prior approval from Synapse's governance team.